# Four members, four caps: working through the near-limit calculation

Suppose an administrator of a Claude Enterprise organization wants to flag anyone who has used 80 percent or more of their spend limit. The Spend Limits API returns effective caps, meaning the limits that actually apply, for several members per call. In the Python SDK, with the `read:spend_limits` scope:

```python
import anthropic

client = anthropic.Anthropic()

effective_limits = client.beta.organization.spend_limits.effective.list(
    user_ids=["user_01AbCdEfGh", "user_01JkLmNoPq"], limit=100
)
```

Two such batches might yield these illustrative values, in USD cents:

| Member | `amount` | `period_to_date_spend` | Result |
| --- | --- | --- | --- |
| A | `"50000"` | `"45000"` | 90 percent, flagged |
| B | `"50000"` | `"10000"` | 20 percent, not flagged |
| C | `null` | `"90000"` | Unlimited, no ratio |
| D | `"0"` | `"0"` | Flagged as at-limit |

The ratio `period_to_date_spend / amount` applies only to positive caps, and the client computes it, since no server-side filter exists for it. Member C has no cap to approach. Member D's `"0"` means included usage only, which counts as already at the limit.

Three responses are open for A and D: set a higher cap through `POST /v1/organizations/spend_limits`, approve a pending increase request when one exists, or get in touch with the member. Member A has asked for more, so the administrator approves the request and names the new cap of $750, which takes `write:spend_limits`:

```python
increase_request = client.beta.organization.spend_limits.increase_requests.approve(
    "slir_01AbCdEfGhIjKlMnOpQrSt", amount="75000", suppress_notification=True
)
```

The `suppress_notification` flag belongs here only if the organization's own system notifies the requester. Had the answer been no, the deny endpoint would take the same request ID.